Tools for an agent should be designed around the tasks the agent performs, not as a copy of every API endpoint, according to Anthropic's forward deployed engineers. To decide how each tool reaches company systems, they write out which reads and writes every workflow step requires and then group them, usually by source system, with one server for each. In Step 04 of their agent playbook, this is how the MCP servers are designed.